An engineer at a property management company is building an assistant that handles tenant repair requests. Tenants often attach a photo of a leaking pipe or a cracked tile. Part of the product makes direct Messages API calls and part runs as a Claude Managed Agents session, and he has spent an hour hunting for the switch that lets each one see pictures.

No switch needs flipping. Vision, Claude's ability to accept and interpret images, is always on in the Messages API and always on in Managed Agents. All Claude models have it.

His only job is to deliver the photo. In a Messages API request, it travels as an `image` content block in the message, ideally placed ahead of the tenant's written description, because an image-then-text order works best.